**Total newcomer question. How does Anthropic get into an S3 bucket that lives in our own AWS account for Enterprise Frontier Safeguards?**

It assumes IAM roles that the EFS CloudFormation stack creates in your account, for example `anthropic-efs-${RoleDigest}-ingest`. `RoleDigest` is the 20-character value that makes a stack's role names its own. The callers are Anthropic's roles in AWS account `804820989669` that match this condition:

```yaml
ArnLike: {"aws:PrincipalArn": "arn:aws:iam::804820989669:role/anthropic-storage-broker-*"}
```

Matching that pattern is not enough. Each assume-role call must also come from Anthropic's AWS organization (`aws:PrincipalOrgID`), present the stack's external ID (`sts:ExternalId`), and carry a source identity (`sts:SourceIdentity`) that the role accepts, such as `anthropic-efs-ingest` for the ingest role.